**Q: New to this. Is it fine to have the agent do all its work and push once at the very end of a long turn?**

It's better to have it deliver along the way. With self-hosted Claude Managed Agents on Kubernetes or Docker Compose, the sandbox (the environment where the agent keeps its files and runs commands) is stopped after about 1 hour and replaced, and only part of the work carries over. Files in `/workspace` are kept. Files in `/tmp` and unsaved memory store changes are lost, and background commands aren't restarted.

So in a long turn, tell the agent to upload its files or run `git push` as it goes. An instruction such as "commit and push after each module you finish" gets completed work out of the sandbox well before the turn ends.